"Which method do I call?" asks a developer adding bill intake to a dental-lab management system. The system is in Python, the text of each bill is already in a variable, and the goal is to get named fields back.

The answer in the Anthropic Python SDK is `client.messages.parse()`, which uses structured outputs, the stable Claude Platform feature that makes Claude's response follow a JSON schema sent with the request. The schema is supplied as a Pydantic model class in the `output_format` argument. The call also takes `model`, `max_tokens` and `messages`, and the model has to be one that supports the feature, such as `claude-opus-5-6`.

```python
import anthropic
from pydantic import BaseModel


class Invoice(BaseModel):
    invoice_number: str
    customer_name: str
    total_amount: float


client = anthropic.Anthropic()
invoice_text = "Invoice #12345\nCustomer: Acme Corp\nTotal: $500.00"

response = client.messages.parse(
    model="claude-opus-5-6",
    max_tokens=4096,
    output_format=Invoice,
    messages=[
        {"role": "user", "content": f"Extract invoice data from: {invoice_text}"}
    ],
)
```